**I send `block_binding` on every request through one shared client wrapper. Is that safe for Claude Haiku 5.5 calls where I skip thinking for speed?**

It isn't. Claude Haiku 5.5 accepts `block_binding` only alongside adaptive thinking:

```
thinking: {"type": "adaptive"}
```

If the wrapper adds it to a request that has `thinking: {"type": "disabled"}`, the Claude API returns a 400. Disabling thinking is allowed on Claude Haiku 5.5 at effort `high` or below, but the two can't appear together. One consequence is that `drop_block`, the mode that drops thinking blocks invalidated by a history edit rather than failing the request, is unavailable while thinking is disabled. Make the wrapper attach `block_binding` only to adaptive-thinking requests.